Some tools are harmless with one input and dangerous with another, so a fixed rule per tool fits them poorly. Claude Managed Agents (beta) can have the server judge every call ahead of execution, using the tool, its input, earlier calls by the agent, and what you have requested. Safe means allowed, high-risk means denied, and an undetermined call waits for you. That behavior is the `auto` permission policy. It provides no human review of what it allows, and an allowed action might be irreversible; where a person has to look first, the tool needs `always_ask`.